`disableDesktopLocalSessions` is a Claude Code setting that turns off Desktop Code sessions that run on the device. It does not remove every kind of desktop session: SSH sessions to other hosts and cloud sessions remain available. The key works only in managed settings, the configuration your organization deploys, so it cannot go in `~/.claude/settings.json`, `.claude/settings.json` or `.claude/settings.local.json`.